Tomás is the only IP lawyer at a furniture maker. His week covers product shapes, brand names and departing engineers, and he wonders how to describe such a mixed job during setup. The cold-start-interview skill of the ip-legal plugin, in Anthropic's claude-for-legal repository, lets him pick several areas. Its practice-mix question reads "Which IP subject matters do you work in? (Select all that apply)" and offers six:

- Patents: prosecution, litigation, licensing
- Trademarks: clearance, prosecution, enforcement, brand protection
- Copyright: clearance, licensing, DMCA, enforcement
- Trade secrets: protection programs, misappropriation, employee exit
- Open source: compliance, licensing, policy
- Design: design patents, trade dress

Tomás would select design, trademarks and trade secrets. The skill uses those picks to prune every later part of the onboarding interview.